`gateway.config.upstream.allowed_ips` is the `values.yaml` key for upstream IP validation in Anthropic's MCP tunnel Helm chart (version 2.1.0, Claude Platform research preview). It matters on those managed Kubernetes distributions that allocate the Service CIDR outside the standard private ranges. On such a cluster, add the key whenever entries in `gateway.config.routes` point at in-cluster Services. The advice holds for programmatic access and for manual provisioning alike.